**Claude in Chrome: Working Inside the Browser**

Claude in Chrome lets Claude operate in the Chrome browser alongside the person using it. Claude can read a web page, click on it, and navigate from one page to the next.

This matters most for tools that have no connector, meaning no direct link between Claude and the tool. Claude in Chrome acts as the bridge in those cases. If something lives in a browser, Claude can read its pages and act on them.

Claude in Chrome also pairs with Claude Cowork, where a user delegates a task to Claude and receives a finished deliverable such as a summary or a spreadsheet. The work divides into two parts. In the browser, Claude collects information and carries out actions. It then brings the results back to Cowork and builds the deliverable there. Both surfaces are used within a single conversation.

Web research shows the pattern well. Suppose a person needs a brief that draws on ten different web pages. Claude can open ten tabs, pull what is on each one, and turn the material into the brief, with no copying and pasting by the user.

Because Claude takes actions on pages as well as reading them, the user keeps a point of control. By default, Claude in Chrome asks before it takes a sensitive action, and the user can approve or deny each request individually.